**Finding the scan result for a new Plugin version**

Whether a freshly uploaded Plugin version has been scanned, and with what outcome, is reported in the Create Plugin Version response of the Claude API's Plugins API. That API serves Claude Enterprise organizations, excluding those with HIPAA readiness enabled, and is closed to Claude Console organizations. An unscanned version shows null. One sample of a scanned version gives a `status` of `completed`, an `assessment` of `warn` and a `reason` of `credential_exposure`:

```json
{"assessment": "warn", "reason": "credential_exposure", "status": "completed"}
```

This object is the value of `content_scan` on the PluginVersion.